Crossbeam Skills, a plugin in the Claude marketplace, contains six skills. Three carry the Crossbeam name: `crossbeam-api-guide`, `crossbeam-co-sell-copilot` and `crossbeam-ecosystem-prospecting`. The other three begin with "ecosystem": `ecosystem-informed-account-brief`, `ecosystem-informed-outreach-writer` and `ecosystem-powered-pipeline-prioritization`. All six appear under the "What's included" heading on the plugin's listing page, which describes them as Claude Skills for partnership and go-to-market teams.